**If I want a Spanish translation and a tiered version of my worksheet from the k12-lesson-plan-creation skill, I'd get a separate Design canvas for each one, right?**

No, they stay on the same canvas. Anthropic's `k12-lesson-plan-creation` skill uses one Design canvas per lesson to hold the printable pages, and each printed sheet is a fixed US-Letter artboard. Its guide `claude-artifact.md` says that tiers, translations or an extra printable go on their own page of that same canvas as another series of artboards. A graphic the teacher projects is handled differently from printables: it goes on its own Design canvas page, named "Teacher figures".